`claude-code-remote` is an MCP server that skips Claude Code's allowlist check on a self-hosted runner. The absence of a matching entry in `allowedMcpServers` doesn't block it, but it does limit it: when no entry matches, the server loads with only its repository tools. The exemption is stated for self-hosted runners, and it covers the allowlist step of server evaluation, which follows the list merge and the denylist check.